**Legacy MCP client against a modern-only server on stdio**

A legacy Model Context Protocol (MCP) client (revision `2025-11-25` or earlier) opens with an `initialize` handshake. A modern-only server (revision `2026-07-28` or later) expects per-request `_meta` instead, so the pairing fails. On stdio, the server rejects `initialize` with a JSON-RPC error. The exact error code is implementation-defined: `initialize` is an unknown method for that server, and the request also lacks the required `_meta` fields. Legacy clients have no fall-forward mechanism.